**Q: Does Zoom's `phone:read` scope stop at calls and messages, or can it see profile and configuration data too?**

It reaches configuration as well. The Zoom plugin's Classic OAuth Scopes reference, in Anthropic's knowledge-work-plugins repository, associates `phone:read` ("View your phone information") with Get a user's profile and Get a user's profile settings. Two line key APIs are included: Get device line keys information, and Get line key position and settings information. The scope also covers List audio items, Get an audio item, List an extension's inbound block rules and List users' phone numbers for a customized outbound caller ID.